Instead of hosting a repository, a solo administrator at a design studio defined the studio's plugin marketplace inline, using the `settings` source in Claude Code's managed settings. With `allowManagedPermissionRulesOnly` on, `/status` lists a skill from that marketplace as ignored. His formatter entry names an npm package with a version attached.

A marketplace defined inline with the `settings` source has its own conditions for the exemption that covers `allowed-tools`, the field in which a plugin's skills and commands pre-approve tools. He should check these points:

- The marketplace has no `command` plugin entries.
- Each `npm` plugin entry has a `registry` field.
- Each `npm` entry's `package` is a bare name such as `@example/formatter`, with no version, URL, or `npm:` alias in it.

He drops the version from the package name and adds the missing `registry` field.